**Pre-release checklist for a Zoom Meeting SDK app in React Native**

This checklist draws on the React Native preflight runbook in the partner-built Zoom plugin for Claude. That runbook is a recommended operational convention and not a required skill file; the skill's entrypoint is `SKILL.md`.

**Names and versions**
- SDK and API names have been validated against the docs or raw-docs, because the runbook warns that they can drift by version. The official docs include https://developers.zoom.us/docs/meeting-sdk/react-native/, and one raw copy is listed at `raw-docs/developers.zoom.us/docs/meeting-sdk/react-native/`.
- The quarterly version enforcement windows have been re-checked ahead of the release update.

**State and events**
- Each meeting or session state change is tied to the participant's identity and role.
- Reconnects and waiting-room transitions have explicit handling.
- Callback, promise and event handlers are idempotent, so a repeated call produces no duplicate action.

**Teardown**
- The app leaves the meeting cleanly and releases SDK resources.
- Listeners and subscriptions are removed when the component or app is torn down.

**Quick probes**
- Init and auth succeed before the app tries to join or start a meeting.
- On the target platform, the join/start flow completes once and without stale state.
- Audio, video and share, the core media controls, respond to the events expected of them.

Only two of these items are ones that the runbook itself ties to release timing: the name validation and the enforcement-window check. The others come from its general preflight checks, which are meant to be run before deep debugging.